A bike-share company built its own lock table so that mechanics' edits and the maintenance agent's edits to station notes would not overwrite each other. The locks sometimes go stale.

Claude Managed Agents memory stores, which keep an agent's text files across sessions, offer optimistic concurrency for this read, modify, write-back flow: the update states what it expects to find and is refused on a mismatch. The mechanism is the `precondition` parameter of `memories.update`. Its only supported type is `content_sha256`, passed as an object with a `type` key and a `content_sha256` key. In the Python SDK, where `mem` came from an earlier read:

```python
client.beta.memory_stores.memories.update(
    mem.id,
    memory_store_id=store.id,
    content="Dock 4 at Elm Street is repaired.",
    precondition={"type": "content_sha256", "content_sha256": mem.content_sha256},
)
```

A mismatch returns `409` (`memory_precondition_failed_error`); re-read and retry. The feature is in public beta under the `agent-memory-2026-07-22` header, which the SDK supplies.